**What default should our team wrapper use for Claude calls?**

*I'm writing the shared Python helper that every service will import. Callers only want the finished answer. Plain `create()` seems the obvious choice.*

Build the helper on streaming. For Claude API requests in Python, the recommended default is to stream even when you need only the complete response. Open the stream, skip the individual events, and call `.get_final_message()`. Callers receive the whole message, and the request gains timeout protection.

```python
def ask(prompt):
    with client.messages.stream(
        model="claude-opus-5-6",
        max_tokens=64000,
        messages=[{"role": "user", "content": prompt}],
    ) as stream:
        return stream.get_final_message()
```

The helper contains no event handling at all. Streaming also avoids the `ValueError` that the SDK raises for non-streaming requests it estimates will last over about 10 minutes.